Suppose a Go program shares one Claude API client but needs a setting changed for a single message. After the context and the params struct, the method accepts extra arguments that adjust that request. The same kind of argument can go to `anthropic.NewClient()` when the setting belongs on all requests. Each one is a closure that modifies a `RequestConfig`, a design called functional options. The Anthropic Go SDK names this type `RequestOption`, and functions in its `option` package return it.

```go
message, err := client.Messages.New(ctx, params,
	option.WithRequestTimeout(20*time.Second),
)
```

Here `params` is an `anthropic.MessageNewParams` value.